**Worked example: from "connect my ERP" to an honest handover**

This walkthrough follows the build-connector skill in Anthropic's Small Business plugin, using the skill's own ServiceTrade illustrations. A connector here is a link that lets Claude read from a business system.

An owner opens with "connect my ERP." The skill has Claude decline to treat that as the requirement, since it has no definition of done and tends to stall until the owner writes off the whole capability. Claude asks what the owner would use first. If the answer is seeing open work orders in the morning brief, the job becomes one endpoint that unblocks one thing.

Before creating anything, Claude describes the connector's reach, because an owner who doesn't know what it can see or do cannot meaningfully agree to it. In the example, the Zapier connection will "see work orders and customers" and "can't change anything or see billing."

At handover, "All set — ServiceTrade is connected" is the reply the skill marks as bad. A custom connector is not a first-party integration, and an owner who believes otherwise will not investigate when data quietly goes stale. The preferred message is:

```
Connected. Worth knowing how this breaks:
  - The token expires in 90 days. I'll flag it before then.
  - If they change their API, this stops working. No warning from their side.
  - If work orders ever show as zero and that seems wrong, it's probably this,
    not your data.
```

The skill singles out the line about zero work orders as the important one, because it trains the owner to spot the failure instead of trusting a wrong answer. It guards against a related gotcha, silent failure: a connector that stops without announcing it yields confidently wrong output, such as a morning brief listing no open work orders that the owner accepts as true.